A contracts manager at a software company has a stack of confidentiality agreements from prospects and wants to know which ones she can send straight for signature and which need a lawyer. The nda-review skill in Anthropic's commercial-legal plugin, part of the claude-for-legal GitHub repository, instructs Claude to sort each inbound NDA (non-disclosure agreement) into one of three buckets. GREEN means route to signature, YELLOW means a lawyer needs to look at specific items, and RED means stop and talk to legal first.

Those three definitions stay the same for every team. What differs is the criteria that put an agreement in each bucket, and Claude takes them from the team's own playbook, stored in `~/.claude/plugins/config/claude-for-legal/commercial-legal/CLAUDE.md`. Because the criteria belong to the playbook, her team's recorded positions decide where each of her agreements lands.